Before opening a site to an agent's web tools in Claude Managed Agents, a developer should check whether the sandbox container ought to reach that site too. In a deny-by-default (`limited`) environment the two grants arrive together: a host permitted so that `web_fetch` can retrieve pages or `web_search` can return results is also reachable from the sandbox. The reason is that both draw on one list, the environment's `allowed_hosts`.